# Design note: chats as side effects of Delete project

**Context.** Our tool deletes claude.ai projects for a Claude Enterprise organization through the Compliance API. This note covers projects in the new projects experience (`is_coordinated: true`), which hold remote sessions rather than chats. Classic projects, which bundle chats, are handled elsewhere.

**Problem.** Delete project can disturb chats, and its response does not identify them. They may sit in any project or in none. Two kinds are exposed:

- *Chats of an upgraded classic project.* Such chats can continue in sessions in the cloud. The upgrade moves most of the owner's sessions in the classic project to the new project, so deleting the new project can delete some of them. The chat itself stays and Get chat messages keeps returning its messages, but it may accept no new messages and may lose content that existed only in its session.
- *Chats opened from a Cowork session.* When the project's owner opened a chat from a Cowork session that the delete removes, the chat can stop taking messages, and it may not remain after the call.

**Decisions.**

1. The export runs before the delete and covers the project's sessions, its attachments and the owner's chats.
2. Owner chats come from List chats with the owner's ID in `user_ids[]` and no `project_ids[]`, since a project filter would miss affected chats located elsewhere.
3. The export report states that the session list can skip some older sessions that the delete nonetheless removes.
4. When a surviving chat from an upgraded project should also go, the tool issues Delete chat for it explicitly.